**Q: I'm wrapping a REST API in an MCP server with several tools. My plan is one shared request function using Node's own `fetch`, with the auth header set only there. Does that match what Anthropic's mcp-builder skill suggests?**

Yes. The skill's Node/TypeScript guide for v2 of the MCP TypeScript SDK puts the upstream API client at module scope, in one `apiRequest` helper that every tool calls, and uses the `fetch` built into Node 20+. That helper is the single place to send whatever the API requires: an API key, a `User-Agent` or a version header. The guide's example passes `fetch` these headers, with the key sent as a bearer token:

```typescript
headers: { Authorization: `Bearer ${API_KEY}`, Accept: "application/json" },
```